**Expedia plugin for Claude: three tools total, right? What are the names?**

Three is right. The Expedia plugin's listing in the Claude marketplace names these tools:

- `search_hotels`
- `search_flights`
- `get_hotel_pdp_offers`

Two of the three have "hotel" in their names, `search_hotels` and `get_hotel_pdp_offers`, and the remaining one, `search_flights`, refers to flights. The plugin as a whole is for planning travel inside Claude, where it searches hotels by destination and dates and compares flight options, with real-time prices and availability. Booking is a separate step, for which the user continues to Expedia.